**What does a single member record actually look like when you list a workspace's service accounts through the Claude API?**

In the example 200 response of the List Service Account Workspace Members endpoint (`GET /v1/organizations/workspaces/{workspace_id}/service_accounts`), the `data` array holds a `ServiceAccountWorkspaceMember` entry with six fields: `created_by_actor_id`, `implicit`, `service_account_id`, `type`, `workspace_id` and `workspace_role`.

```json
{
  "data": [
    {
      "created_by_actor_id": "created_by_actor_id",
      "implicit": true,
      "service_account_id": "service_account_id",
      "type": "service_account_workspace_member",
      "workspace_id": "workspace_id",
      "workspace_role": "workspace_admin"
    }
  ],
  "next_page": "next_page"
}
```

Here `type` is `"service_account_workspace_member"` and the role shown is `workspace_admin`. The ID fields contain placeholder text instead of real IDs. The `next_page` field sits outside the entries and holds the cursor for the next page.